**The learner workbook in the Train the Trainer kit**

The learner workbook is the hands-on companion in Claude Academy's AI Fluency for pK-12 Train the Trainer kit. A facilitator hands it to the teachers who take part in the AI Fluency session. With it, those teachers can practice the 4Ds themselves. The kit's other two pieces are the deck and the facilitator guide.